**Q: I allowed access to one of my Claude Code projects in Claude Duet. I assumed that only affects Duet, so my other projects still can't see it, correct?**

That assumption is wrong in the usual case. With Claude Code Projects (public beta), when you allow access to a project in Claude Duet, Claude in your other projects can access that project too.

There's one exception: your other projects don't get in if you turned off that project's **Let Claude access this project from elsewhere** setting. You'll find it in the project's **Project settings > General**, at claude.ai/code or in the desktop app. Cross-project access, which lets Claude read another project's conversation, threads, files, and instructions, is available on Pro, Max, and Ultra plans.